Claude Sheets, the beta spreadsheet inside Claude for Pro, Max, Ultra, Team, and Enterprise plans, brings data in by importing a CSV file, importing from Google Sheets, or importing from Excel. Pasting from Excel or Google Sheets works too. To download a sheet, export it as an .xlsx or CSV file. To continue working in another tool, use "Send to."